# Troubleshooting: Create Plugin returns 409 or 503

**Applies to:** `POST /v1/organizations/plugins` in the Plugins API, which is available to Claude Enterprise organizations, and not to Claude Platform (Claude Console) organizations or those with HIPAA readiness enabled.

**First step:** the status alone is not enough, because two different conflicts share 409. Read `error.details.error_code` in the response body. The endpoint can also answer with the general HTTP errors that any method returns.

### 409, `plugin_name_taken`

A Plugin's `name` comes from its manifest and has to be unique within its plugin marketplace. This code means the marketplace already holds that name. When a Plugin is the holder, `details.plugin_id` gives its ID. The field can be missing, so do not depend on it.

### 409, `skill_name_taken`

This one concerns the organization's library marketplace, where a Plugin goes when the request has no `marketplace_id`. One of the Plugin's skills carries the same name as an organization skill that the Plugins API does not list. The colliding name is in `details.skill_name`. There are two fixes: give the Plugin's skill another name, or remove the organization skill in claude.ai.

### 503, `registration_pending`

The upload partly succeeded. The Plugin and its first version were stored, but they are not yet usable in claude.ai. `plugin_id` and `plugin_version_id` in `details` identify what was saved.

Do not send the create again. The name now belongs to the stored Plugin, so a second attempt would come back as `plugin_name_taken`. Create a version on the stored Plugin instead, and that completes it.